**Events supported by `track_progress`**

`track_progress`, the Claude Code Action v1.0 input for tracking comments, only works with certain GitHub events. For pull requests these are `opened` (new PR created), `synchronize` (PR updated with new commits), `ready_for_review` (draft PR marked as ready) and `reopened` (previously closed PR reopened). For issues they are `opened` (new issue created), `edited` (title or body modified), `labeled` (label added) and `assigned` (issue assigned to a user). Using `track_progress: true` with any unsupported event causes an error.